`resultType` is a string field on Model Context Protocol (MCP) results such as `ReadResourceResult` (for `resources/read`) and `ListResourceTemplatesResult` (for `resources/templates/list`). It identifies the type of the result so the client can determine how to parse the object. Servers implementing protocol version 2026-07-28 MUST include it. Servers on earlier protocol versions do not send the field, and for backward compatibility a client receiving such a result MUST treat the missing value as `"complete"`.